Tool-result clearing in the Claude API (`clear_tool_uses_20250919`, beta `context-management-2025-06-27`) has no inference cost, but it does interact with prompt caching. Replacing old tool results with placeholders invalidates cached prompt prefixes, so cache write costs are incurred every time clearing fires. The requests that follow can reuse the newly cached prefix. The `clear_at_least` setting exists for this trade-off: it guarantees a minimum number of cleared tokens so that the invalidation is worthwhile.